An on-call engineer at a ticketing marketplace is paged at night about the seat-recommendation service. The runbook lists its dependency as "Claude Models on Google Cloud", and nothing more. That phrase, without a parenthetical, covers two offerings: the Anthropic managed one and Vertex AI, the Google managed one.

The outbound request logs can settle it. A host of `claude.googleapis.com` means Claude Models on Google Cloud (Anthropic managed). A host with `aiplatform` in it, for example `aiplatform.googleapis.com`, means Vertex AI.

The repository offers a second check through the SDK client's name. `GoogleCloud` in the name, or `googlecloud` in Go, points to the Anthropic-managed platform. `Vertex` in the name, or `vertex` in Go, points to Vertex AI. The granted IAM roles are a third clue. When none of these checks gives an answer, the engineer should ask the service's owners which offering they use.